"Nothing ships until you've reviewed and approved it," Anthropic states, describing how the user keeps control of delegated work. By Anthropic's account, a question that only the user can settle is put to them by Claude and reaches their phone, and a draft can be steered in a new direction mid-meeting while Claude continues. This is how decisions are handled in Claude Cowork, which came to mobile and web on July 7, 2026.